`whiteboard:read:list_whiteboards` and `whiteboard:read:whiteboard` are the two read scopes for Zoom's Whiteboard MCP server, as listed under required scopes in the `zoom-mcp/whiteboard` skill of the partner-built Zoom plugin for Claude. A third scope, `whiteboard:write:whiteboard`, is listed separately: the skill describes it as write-capable Whiteboard metadata advertised by the gateway.

```text
whiteboard:read:list_whiteboards
whiteboard:read:whiteboard
whiteboard:write:whiteboard
```